**Odd problem here. My Zoom bot runs in Docker, the audio subscription reports success, and then nothing arrives, not one audio callback. What am I missing?**

The Zoom plugin's Linux transcription bot guide describes exactly this symptom for a Zoom Meeting SDK bot under the name "No Audio in Docker". Its fix is to create the file `~/.config/zoomus.conf` with a `[General]` section containing `system.audio.type=default`:

```bash
mkdir -p ~/.config
echo "[General]\nsystem.audio.type=default" > ~/.config/zoomus.conf
```

The same guide also says to set up PulseAudio for audio access in Docker or other headless environments. Its example Dockerfile installs `pulseaudio` and `pulseaudio-utils`, and its `setup-pulseaudio.sh` script starts the daemon and creates a virtual speaker and a virtual microphone:

```bash
pulseaudio --start --exit-idle-time=-1
pactl load-module module-null-sink sink_name=virtual_speaker
pactl load-module module-null-sink sink_name=virtual_mic
```